**I have a job that feels too big for a single Claude Code conversation. Can Claude split it across a lot of agents, and how would I keep track of that?**

Dynamic workflows were built for this. Claude Code introduced them in version 2.1.154 on May 28, 2026, so that users could take on larger, more complex tasks. You start one by asking Claude to create a workflow. Claude then orchestrates the work across tens to hundreds of agents, which run in the background. To keep track, use the slash command that displays your runs:

```
/workflows
```

Asking and viewing are separate steps: the request to Claude creates the workflow, and `/workflows` is where you look at the runs.